A join token for recording a Zoom meeting locally comes from the API Get a meeting's join token for local recording. Two classic OAuth scopes are associated with it, and they differ in whose token information an app may view. For an account's users the scope is `meeting_token:read:admin:local_recording`, while for a single user it is `meeting_token:read:local_recording`. The partner-built Zoom plugin for Claude in anthropics/knowledge-work-plugins lists both.